Coaches using a marathon-training planner asked to see the strategy tips that the stronger model gives the plan-writing model. The developer reused a parser from an older Messages API project, pointed it at the planner's Claude Managed Agents session, and got nothing back.

The parser searches for `advisor_tool_result` blocks. Those are how the Messages API returns output from the advisor, the beta feature in which a higher-intelligence model guides a faster one mid-task. Managed Agents delivers the same kind of guidance differently. When `advisor` is enabled in the agent's `multiagent` block, advice arrives as thread events on the session's event stream, and it does not appear as `advisor_tool_result` blocks in a response. To show coaches the tips, the application has to watch the session's event stream and pick up the advice from the thread events there.